An office manager at a commercial brokerage sets up software for a team of six. The brokers have asked for two things from Claude: help reviewing whole deal packages, and help pulling the key terms out of individual leases. Browsing options, she finds two similarly named CREparser offerings and wonders whether the team needs both.

One is enough. The CREparser Deal Review plugin in the Claude marketplace includes lease abstraction, the work of extracting a lease's terms into a summary. For that reason, CREparser Lease Abstraction is not needed alongside it. She can add CREparser Deal Review alone and skip the second install. The plugin handles leases together with rent rolls, T12 operating statements, offering memoranda and loans, which meets both of the brokers' requests.